**Letting another service receive MCP webhooks for a client**

A Model Context Protocol client can get webhook-delivered events without accepting the HTTP POSTs itself. The MCP Events extension (SEP-3415, Final, created 2026-10-05) allows the registered callback address to belong to a separate component. That intermediary takes in the server's webhooks, and clients then obtain the events from it by polling or through a push stream. This arrangement is a common one, and the intermediary is known as a forward proxy.